**Q: How do I confirm that a TRES rollup adds up?**

Use the Rollup Breakdown report, type `ROLLUP_BREAKDOWN`. The `tres-report-analyzer` skill of the TRES Finance plugin for Claude Code follows an analysis playbook that instructs Claude to verify, in the `raw_data` tab, that the individual transaction amounts sum to the rollup total.

Three other items accompany that verification. Claude is to count the original transactions against the rollup parents, give the date range of the underlying transactions, and identify the largest rollup group, which the playbook defines as the one with the most individual transactions behind a single rollup.